`client.messages.create` in the Claude API Python SDK continues a turn that mixed server tools (run by Anthropic) with client tools (run by your code). Given the first `response` and the original `tools` and `messages`, build one `tool_result` per `tool_use` block, then call it again with the same tools. A fixed string stands in here for real tool output.

```python
tool_results = [
    {"type": "tool_result", "tool_use_id": block.id,
     "content": "Linux demo-host 6.8.0-52-generic x86_64 GNU/Linux"}
    for block in response.content
    if block.type == "tool_use"
]

if response.stop_reason == "tool_use" and tool_results:
    continuation = client.messages.create(
        model="claude-opus-5-6",
        max_tokens=4096,
        tools=tools,
        messages=[
            *messages,
            {"role": "assistant", "content": response.content},
            {"role": "user", "content": tool_results},
        ],
    )
```